A product manager at a small startup spends most of her planning time in Claude, and she also keeps the mockups for a new signup screen in Magic Patterns. She wants to talk through those mockups and try changes without leaving the conversation she already has open.

The Magic Patterns plugin addresses this. It is listed in the Claude marketplace at claude.com/marketplace/plugins/magic-patterns, and its listing says it lets users discuss and iterate on Magic Patterns designs directly from Claude. The discussion of a design and its next revision can therefore both happen from Claude.

To get it, she opens that marketplace page and selects "Add to Claude", which opens in a new tab. The listing's one-line summary of the plugin reads "Discuss and iterate on Magic Patterns designs".